Two jobs share one query at a greenhouse-automation startup: an hourly check for cloud sessions that have seen fresh activity, and a one-time import of last year's sessions. The hourly check succeeds, while the import is refused.

Claude's Compliance API gives each job its own ordering on `GET /v1/compliance/apps/sessions/remote`, the list of remote sessions, which run in the cloud. The hourly check fits `order_by=updated_at`, which is meant for polling for sessions with new activity and requires `updated_at.gte` or `updated_at.gt`. A first-page bound more than 30 days ago returns this 400 `invalid_request_error`:

```text
With order_by=updated_at, updated_at.gte or updated_at.gt must be within the last 30 days. To read older sessions, use order_by=created_at.
```

The import should therefore use the default order, `order_by=created_at`, and drop its `updated_at` filter, which that order does not accept.